Dwell time and coverage are the two metrics that Anthropic's guide "Zero Trust for AI agents" advises instrumenting before investing anywhere else in detection. Dwell time is how long passes between an anomaly occurring and a human becoming aware of it. Coverage is the fraction of alerts that actually get investigated. The guide says AI-assisted automation has the greatest leverage to move these two metrics, and that they matter most when exploit windows shorten.